**I do month-end for a small firm. Am I right that BillingMart's Claude plugin has ageing reports for both receivables and payables?**

You are right. The tools listed for BillingMart's MCP server in the Claude marketplace include `ar_ageing_report` and `ap_ageing_report`, where AR stands for accounts receivable and AP for accounts payable. Both names use the spelling "ageing". Other reporting tools on the list include `cash_forecast`, `collections_insights` and `accounting_export`. These fit with the listing's description of the server's key features, which include accessing accounts receivable, accounts payable and financial reports from the connected user's BillingMart workspace.